**Require this organization in Claude Desktop**, the Enterprise Admin Console switch that makes the **Switch and restart** prompt impossible to dismiss, has an exception for devices with a managed profile. If that profile sets an inference provider or bootstrap keys, no prompt appears while Claude Desktop is open on the profile's configuration. Turning the switch on therefore doesn't prompt users on those devices during that time.